The `claude-api` skill, an Agent Skill containing reference material for the Claude API and Claude Managed Agents (beta), is open source. Its source lives in the Anthropic skills repository at github.com/anthropics/skills. An `npx` command installs it from there, with the `--skill` flag selecting this skill by name:

```bash
npx skills add https://github.com/anthropics/skills --skill claude-api
```